`user.message`, `user.interrupt`, `user.tool_confirmation`, `user.custom_tool_result`, `user.define_outcome` and `system.message` are the six event types a client can send to a Claude Managed Agents session through `POST /v1/sessions/{id}/events`. In order, they send a user message, interrupt the running agent, approve or deny a paused tool call, return a custom tool's result, start a rubric-graded iterate loop, and append system-level context. Five carry the `user.` prefix, and one carries `system.`.